Before Claude can produce a deliverable, it needs inputs and a description of the finished result. The inputs can be a few dropped-in files, a folder on the user's machine, or a link to a frequently used app like Gmail, Slack, Notion or a CRM; the description says what should exist at the end and supplies whatever context is required. That is how Anthropic's Austin Lau told new users, in June 2026, to set up a task in Claude Cowork.